Pyvar Portfolio Analytics goes beyond portfolio optimisation and Sharpe/Sortino measures. This Claude marketplace plugin also lists Brinson attribution and Fama-French factor models among its 50 functions, with the latter appearing as "FF5" in the plugin's summary line. That same line closes with three more areas, given only by their abbreviations: PCA, HMM and ESG.